Aiko is porting a small demo agent from TypeScript to Python. The original loads a plugin and limits the run to three turns, and she isn't sure whether to copy the option name as it stands.

The Claude Agent SDK names its maximum-turns option differently in each language, and in both it sits alongside `plugins`. TypeScript uses camel case, `maxTurns`, in the `options` object passed to `query()`:

```typescript
options: {
  plugins: [{ type: "local", path: "./my-plugin" }],
  maxTurns: 3
}
```

Python uses snake case, `max_turns`, as an argument to `ClaudeAgentOptions`:

```python
from claude_agent_sdk import ClaudeAgentOptions

options = ClaudeAgentOptions(
    plugins=[{"type": "local", "path": "./my-plugin"}],
    max_turns=3,
)
```

For her port, Aiko rewrites `maxTurns: 3` as `max_turns=3`, keeps the plugin entry with its `"local"` type and path, and passes the options to Python's `query()`.